A study group leader wants to save time by sorting whole courses into two piles, one where California matches everyone else and one where it differs. She is about to put the law of agreements in the first pile.

The `bar-prep-questions` skill in the Law Student plugin of Anthropic's claude-for-legal repository uses this very subject, Contracts, to show why such labels mislead. According to the skill, Contracts holds rules on which California diverges, namely California statute of frauds carve-outs and California-specific consumer contract rules. It also holds rules on which California does not diverge, namely UCC § 2-207 and Restatement § 71 consideration.

A single tag such as "[CA does not materially diverge on this subject]" would cover both groups and hide the divergences that matter. The skill therefore tells Claude to place each tag inside the question, at the rule being tested.